An interactive fiction app holds sessions of dozens of turns, and every new request resends the story so far. Its developer noticed input costs climbing, in part because Claude's earlier reasoning rides along with the history.

Prompt caching on the Claude API addresses this. Thinking blocks, which hold Claude's reasoning from earlier turns, are billed as input tokens when they stay in the context. With prompt caching, earlier turns, thinking included, are billed at the cache read rate, a price that differs by model.

One condition affects her design. She had considered adjusting the thinking settings from scene to scene, but those settings need to stay the same between requests so that the cache keeps matching. Choosing one thinking configuration at the start of a session and holding it for every turn preserves the saving.